"Virtual event experience" is the first scenario in the Unreal Meeting SDK skill of the Zoom plugin, a partner-built Claude plugin in Anthropic's knowledge-work-plugins repository. It has three parts. The Unreal scene renders a branded environment for the event. The Zoom Meeting SDK feeds participant media into surfaces within that scene. Hosts control the sessions from an Unreal UI panel.